**Directories beyond the first-party plugins in claude-for-legal**

`external_plugins/`, `managed-agent-cookbooks/`, `references/` and `scripts/` hold what lies outside the first-party plugins in the `claude-for-legal` repository. Vendor-maintained plugins go in `external_plugins/<vendor>/`. Each Managed Agents cookbook has a folder at `managed-agent-cookbooks/<name>/` containing `agent.yaml`, `subagents/` and `steering-examples.json`. The `references/` directory keeps shared templates, namely company-profile and dashboard. Five tools sit in `scripts/`: `validate.py`, `lint-tool-scope.py`, `orchestrate.py`, `deploy-managed-agent.sh` and `test-cookbooks.sh`.